A CIO preparing a Claude Enterprise rollout wondered which future change would hurt more: needing an extra organization someday, or discovering that too many units had been packed into one. The two are not equal in cost. In Claude Enterprise, where an organization is the boundary around members, groups, settings, and data, adding a separate second organization later is cheaper than pulling apart one organization that was consolidated too much. Pulling one apart is a full rebuild: a second organization has to be stood up, domain verification sorted out across both, and the moving members re-provisioned, with disruption for those people. So she checked contracts, identity providers, and data-isolation requirements up front, to avoid folding in a unit that would later need extracting.